# Decision Guide: Choosing a Mode of `/ip-legal:takedown`

The `/ip-legal:takedown` skill in the ip-legal plugin of Anthropic's anthropics/claude-for-legal repository offers three modes for DMCA §512 copyright work. These questions lead to the right one.

**Does anything sit outside the US?** Section 512 of the DMCA is US federal law. The skill tells Claude to flag the issue before drafting whenever the service provider, the content or the infringer is outside US jurisdiction. In that case an EU Digital Services Act (DSA) notice, a UK Online Safety Act (OSA) notice or a local-regime instrument may be needed instead of a DMCA notice, or in addition to it.

**Are you asserting your copyright?** Choose `--send`, which drafts a §512(c)(3) takedown notice.

**Did someone send you a takedown?** Choose `--respond`. Claude is directed to read the incoming notice and weigh license, fair use, defects, the host's compliance with §512(g) and how credible the sender is. The result is a triage memo, written after Claude presents the options of comply, counter, engage and ignore and makes a recommendation.

**Do you want removed content put back?** Choose `--counter`, which drafts a §512(g)(3) counter-notice. The skill notes that such a notice consents to federal court jurisdiction in the claimant's district, with a designated district applying to non-US subscribers, and it warns that this consent is not a formality.

**Are you unsure which applies?** Run the command with no flag:

```
/ip-legal:takedown
```

The skill then has Claude ask once, "Are we sending a DMCA takedown, triaging one we received, or drafting a counter-notice?"